Sofia teaches high-school physics and built a Python chatbot around a weather-station tool on a Model Context Protocol (MCP) server. The tool hands back readings as machine-readable data with no written description, and her conversion code, which only looks for text, sends Claude nothing.

Those readings are in the result's `structured_content`, data that an application can use directly. The Python "Build an MCP client" tutorial (MCP Python SDK 2.4.0 or higher) has a fallback for this: when a result has structured content but no non-empty `TextContent` block, the client serializes the data with `json.dumps` and gives it to Claude as a text block. If the result already has text, the JSON is not added.

```python
has_text = any(isinstance(block, TextContent) and block.text for block in result.content)
if result.structured_content is not None and not has_text:
    content.append({"type": "text", "text": json.dumps(result.structured_content)})
```